**My key covers the parent organization, so the chat endpoints include our Claude Console orgs too, right?**

*We run Claude Enterprise with both kinds of linked organization.*

Not for chats. The Compliance API treats its two endpoint families differently. With a key that covers the parent organization (the tenant's top-level container), the directory endpoints for organizations, users, roles, and groups return data from every linked organization, claude.ai and Claude Console alike.

The content endpoints, meaning chats, files, projects, project attachments, and sessions, serve Claude Enterprise data only. In particular, the chat, file, and project endpoints return claude.ai chats, files, and projects. Expect your Claude Console organizations to appear when you query the directory, and expect chat results to come from claude.ai.